**All I have is a `msgbatch_` ID and a job I no longer want. Can Claude's API abort it, and what comes back?**

Yes, as long as the batch is currently processing. The Message Batches API has a cancel endpoint that takes the batch ID. In the Python SDK:

```python
import anthropic

client = anthropic.Anthropic()

message_batch = client.messages.batches.cancel("msgbatch_01HkcTjaV5uDC8jWR4ZsDV8d")
print(message_batch)
```

The call returns the batch object, and its `processing_status` reads `canceling`. That value means cancellation has begun but isn't finalized yet. Poll the batch until the status becomes `ended` to know that it's done.